Claude Code runs in your terminal or IDE and works with your access: your local credentials and your filesystem. Nobody but you sees what it does. It is best for hands-on coding in your own checkout. The neighboring options use different mechanisms. Claude Tag works in Slack channels with service-account credentials an admin sets, and Cowork works in claude.ai chat with your personal OAuth connectors.